The `"enabled"` thinking type, which carries a `budget_tokens` number, gives a model a thinking budget in the Messages API. Claude Sonnet 5.6 does not accept it. Sending `thinking: {"type": "enabled", "budget_tokens": N}` to `claude-sonnet-5-6` produces a 400 error with this message:

```text
"thinking.type.enabled" is not supported for this model. Use "thinking.type.adaptive" and "output_config.effort" to control thinking behavior.
```

Projects coming from Claude Sonnet 4.6, Sonnet 4.5, Sonnet 4 or Haiku 4.5 are the ones this breaking change affects.